**Hi! First time doing a cost review of a Claude API app. I've read the code and have rough guesses for each fix. Is there anything I should ask the team for before I rank them?**

Ask whether the application already logs `response.usage`, the token-usage object on each response, for every request. If it does, request a representative day's worth. Reading existing logs involves zero API cost, and it replaces your guesses about cache hit rate, the input/output split and thinking-token spend with measurements. It also settles how you may express savings ceilings: app-side usage logs support a percentage of the current bill, whereas a code read with no usage or billing data supports only relative buckets such as largest, medium and small.